**My Production Lens Audit shows the AI tool saves time in a couple of stages. That means I'm finished and the tool wins, right?**

Not yet. A Production Lens Audit, the exercise from Claude Academy's AI Fluency for Creative Work course, ends with an honest decision on whether the tool's new and shifted costs are smaller or larger than the savings it brings. Savings are only one side of that comparison. Your stage-by-stage map records what the AI tool lowers, raises, shifts and introduces across Time, Effort and Resources, so set the costs it moved or added against the ones it cut. Either result is possible: the new and shifted costs may turn out smaller than the savings, or larger.